**The `.bak` check before a Claude for M365 store swap**

The `.bak` check opens the swap step when an IT administrator restores an earlier Claude for M365 store on Windows. A store is the set of IndexedDB folders that holds the add-in's chat history and uploaded skills, and a swap puts the earlier one back after a Microsoft 365 update opened the add-in on an empty storage folder. With every Office app closed, the administrator inspects the `Default\IndexedDB` folder that Office currently uses. Any name ending in `.bak` means folders from an earlier swap remain, so the administrator stops and renames or copies nothing.